The `triage-nda` skill, invoked as `/triage-nda`, belongs to the Legal plugin in Anthropic's knowledge-work-plugins GitHub repository and screens incoming non-disclosure agreements (NDAs). Step 5 of its workflow tells Claude to output a structured "NDA Triage Report". The report opens with six header fields: classification, parties, type, term, governing law and review basis. The review basis records whether the organization's playbook or the default standards were applied.

```
## NDA Triage Report

**Classification**: [GREEN / YELLOW / RED]
**Parties**: [party names]
**Type**: [Mutual / Unilateral (disclosing) / Unilateral (receiving)]
**Term**: [duration]
**Governing Law**: [jurisdiction]
**Review Basis**: [Playbook / Default Standards]
```